Each client engagement in Anthropic's privacy-legal plugin (claude-for-legal repository) gets one file that records who is involved and how the work differs from the norm. The body holds Parties, naming the client and counterparty, then Matter type, Key facts, Matter-specific overrides, Related matters and Notes on confidentiality. Above these sit the matter's title, its slug, the date opened in YYYY-MM-DD form, its status, and a confidentiality level of standard, heightened or clean-team. At the very top is a role-dependent work-product header governed by `## Outputs` in the plugin config. This layout is the matter-workspace skill's `matter.md` template.